**I'm setting up a fresh machine and want the example DOCX skill to work. What do I have to install, and what is each piece for?**

The DOCX skill in Anthropic's November 19, 2025 article "How to create Skills" lists five required dependencies, to be installed if they are not already available:

```bash
sudo apt-get install pandoc
npm install -g docx
sudo apt-get install libreoffice
sudo apt-get install poppler-utils
pip install defusedxml
```

In that order, pandoc handles text extraction, docx creates new documents, and LibreOffice does PDF conversion. Poppler, installed as `poppler-utils`, supplies `pdftoppm`, which converts PDF to images. The last one, defusedxml, is there for secure XML parsing. Three of the five come through `apt-get`, one through npm and one through pip.